**Budget updates on a Claude Managed Agents session: the two accepted forms**

A budget update changes the spending cap of a Claude Managed Agents (beta) session that was created with a budget. The first form supplies a new `max_list_cost`, which replaces the existing cap and is expressed in cents, so "500" means $5. The second form passes `"budget": null`, which removes the budget altogether. Either form automatically resumes any work that paused because the session reached its cap. Removal can't be undone on that session.